A Claude Code channel plugin for a chat platform such as Telegram or Discord runs locally and polls the platform's API for new messages. When someone sends the bot a direct message (DM), the plugin receives it and forwards it to Claude. Because the plugin polls, there is no URL to expose. Channels, the MCP servers that push events into a Claude Code session, are in research preview, and Team and Enterprise organizations must explicitly enable them.